**`a relay loop between sessions was cut`**

Claude Code gives this reason when a recipient session's inbox drops a cross-session message that continued a long chain of replies between sessions, of a kind that can be cut off, such as one including a session beyond this machine. To get the exchange moving again, type the next instruction into one of the sessions yourself. Any message Claude sends in response to your own prompt starts a new chain.